**RLHF and the Claude assistant**

RLHF stands for reinforcement learning from human feedback, and it was used to create the helpful and safe Claude assistant. The starting point, a pretrained model, is not inherently good at following instructions or answering questions. The evaluation output in the Claude Cookbook's Retrieval Augmented Generation guide (July 2, 2024) presents this as the key difference between the pretrained model and the finished assistant.